An output attachment links a model-generated file to the assistant turn that produced it in a claude-api skill eval trace. The runner first writes the file under the variant directory (`baseline` or `v<N>`), then references it on the turn:

```json
{"role":"assistant","content":"...","attachments":[{"kind":"html","ref":"baseline/out/case_3.html"}]}
```

The `ref` path is relative to the flow root, the `.claude/hillclimb/<flow>/` directory. That holds for every `ref`, whether the full report or the lite report is built.